Chen reviews audits for a team with a very large database server codebase. He worries that any analysis spanning the whole project will fill its gaps with guesses based on file names. The Default Attack Surface Reduction stage of the attack-surface-analysis skill, part of the Claude Security plugin for Claude Code, sets both requirements together. It tells Claude to track every code path at the scale of the whole codebase, and it still demands a recorded reachability trace, starting from a named entry point, behind every claim. A trace follows the actual code path to the candidate, which is code reachable by default but unused by default functionality. When a trace cannot be completed, the candidate is marked unproven, excluded from all counts and listed separately. Chen can check each claim against its record under `findings/`.